A participant develops a headache two days after starting a study drug, but she also began a stressful new job. The principal investigator has to record how likely the drug is to be the cause.

Anthropic's clinical-trial-protocol skill (healthcare plugin, anthropics/healthcare) writes a 5-point attribution scale into protocol Section 8.3.3.2 for an adverse event's relationship to the study intervention:

- Not Related: clearly explained by other causes
- Unlikely: doubtfully related; alternatives more likely
- Possible: reasonable temporal relationship but other factors possible
- Probable: likely related; alternatives less likely
- Definite: clear temporal relationship, known pattern, no other explanation

The investigator assesses each adverse event and documents the rationale. When uncertain, the instruction is to use "Possible" or "Probable." Here the timing fits but another factor exists, which matches the wording for "Possible."